Every quarter, an operations manager spends an afternoon lining up planned spending against real spending, working out the gaps, and then writing a short note for his director. He would rather review a finished result than do each step by hand.

This is agentic work in unified Claude, which combines chat and Claude Cowork for Claude Enterprise members on web, desktop, and mobile. Agentic work is where Claude runs code or works with files and returns finished work for the member to review. The manager points Claude to the quarter's budget and actuals, and Claude runs the variance analysis and drafts the findings as a one-page memo. He then reviews it. Had he done the analysis himself and only asked for help with the summary, that would be chat. Depending on the task, agentic work can use more tokens than a quick chat.